Knowing that an install serves its new certificate depends on how the Claude Enterprise MCP tunnel was deployed. For Helm, the rollout is finished and `kubectl -n mcp-tunnel get pods -l app.kubernetes.io/component=gateway` lists only new pods. For Docker Compose, rerun this from the deployment directory:

```bash
docker compose logs --since 1h mcp-proxy
```

Recreate the proxy and tunnel client containers if the expected line hasn't appeared after 2 minutes, and copy the new certificate to any hosts you added. The line, timed later than the setup run, reads `TLS certificate reloaded`.